A freelance developer experimenting with the email-agent demo in Anthropic's claude-agent-sdk-demos repository has piled four inbox automations into one long script and copied the email type definition into it by hand. Changing one rule risks breaking the others.

The demo organizes this kind of automation as listeners, event-driven scripts that react to email or time events. Each listener is its own TypeScript file in `agent/custom_scripts/listeners/`, and the shared types live one level up in `agent/custom_scripts/types.ts`:

```
agent/custom_scripts/
├── listeners/
│   ├── boss-urgent-watcher.ts
│   ├── daily-summary.ts
│   ├── package-tracking.ts
│   └── auto-archive-newsletters.ts
└── types.ts
```

He splits his script into one file per automation, deletes the copied definitions, and starts each file by importing the shared types instead:

```typescript
import type { ListenerConfig, Email, ListenerContext } from "../types";
```

The relative path `../types` works because the `listeners/` folder sits beside `types.ts`.